Does upgrading the advice-giving model force an upgrade of the executor model too? With the beta advisor tool on Claude Platform, it doesn't, because one advisor is compatible with every executor. Before making the swap, check whether the application logs, displays or parses what the advisor says, since this advisor's advice comes back encrypted. The model is Claude Fable 5.2, selected by putting its ID in the advisor definition's `model` field:

```json
"model": "claude-fable-5-2"
```